A tutor lets his teaching assistant message his Telegram bot. The assistant then changes her Telegram handle, and he wonders whether she has lost access.

She hasn't. The allowlist in the Telegram plugin for Claude Code stores numeric Telegram user IDs, such as `412587349`, rather than usernames. Usernames are optional and can be changed, while numeric IDs are permanent, so an entry keeps pointing at the same person whatever handle she uses.

The tutor manages entries by number from his Claude Code session. The first command below adds a user ID directly, and the second takes it off the allowlist, for example when the term ends:

```
/telegram:access allow 412587349
/telegram:access remove 412587349
```